**Our finance team plans in euros. Can I set the spend cap on a Claude Managed Agents session in EUR, and what prices does the cap count against?**

Euros aren't an option: USD is the only supported `currency` for a session budget, the hard spend cap you can attach to a Managed Agents session (beta `managed-agents-2026-04-01`). Convert your euro figure to dollars yourself before sending the request. Spend is measured at list prices, which matches the field's name, `max_list_cost`. A budget in the `POST /v1/sessions` body reads:

```json
"budget": {
  "type": "limit",
  "max_list_cost": { "amount": "2500", "currency": "USD" }
}
```

The amount is in US cents as an integer string, so this example limits the session to $25.00 of list-priced cost.